**An unrestricted pod as the baseline for egress testing**

Before testing a Claude Code self-hosted runner's network limits on a Kubernetes cluster, you need a baseline from a pod those limits don't touch. Such a pod lives in a different namespace, keeps the default DNS settings, has no egress policy applied and carries no init container. Its `net.ipv4.ping_group_range` sysctl holds the value `0 2147483647`. Wait until it is running, then launch the checks through `kubectl exec`. This baseline is the control run of the egress check script (`egress-check.sh`) for the self-hosted Agent Proxy, in public beta.